**Changing how closely you watch Claude Code**

Devon maintains an internal inventory tool. Some mornings he wants to approve everything Claude Code does, and on other days he is happy to let it get on with routine chores. He wants a quick way to move between those two styles of working.

Permission modes are the Claude Code feature for this. A permission mode sets how much oversight he keeps while Claude works. Pressing Shift + Tab cycles from one mode to the next. Manual mode asks before every file edit or command. Auto-accept mode approves file edits and common filesystem commands automatically but still asks about other commands. Auto mode runs without routine prompts while a background safety check screens most actions. Devon keeps pressing Shift + Tab until he lands on the level of supervision he wants.